**When a Claude Code plugin's background command stops running**

A user's plugin has stopped receiving new output from its tool, and the command that used to run once per session no longer runs. In Claude Code this follows an edit by the marketplace maintainer to a plugin with a `command` source: either the `command` value changed or the `mode` was switched, and the user's copy of the marketplace has picked that up. The replacement command executes only once that user reinstalls or updates the plugin.